Noor keeps searching the Claude for Desktop window for the controls that a coworker showed her, the ones that appear for connected tools. Her copy of the app shows none of them, and she suspects a broken install.

Those controls are the Model Context Protocol (MCP) UI elements, and they show up in Claude for Desktop only if at least one MCP server is properly configured. An MCP server is a program that provides capabilities such as tools, functions the LLM can call with user approval. Servers are added under the `mcpServers` key of the app's configuration file, `claude_desktop_config.json`. An entry for a compiled weather server on macOS or Linux looks like this:

```json
{
  "mcpServers": {
    "weather": {
      "command": "/ABSOLUTE/PATH/TO/PARENT/FOLDER/weather/target/release/weather"
    }
  }
}
```

Noor creates the file if it is missing, fills in the real absolute path, saves, and restarts Claude for Desktop.